**Q: I just spent an hour debugging an auth flow with Claude Code. Surely that same conversation is the best place to ask for a security review, since Claude knows the code so well now?**

Anthropic's CLAUDE.md guide (November 25, 2025) warns against exactly that. It describes debugging a complex authentication flow and then needing a security review of the same code. The debugging details color Claude's security analysis, the guide says, potentially causing it to overlook issues or to focus on concerns that were already resolved.

The guide's advice is to tell Claude to use a subagent for the new phase. Subagents in Claude Code maintain isolated context, which prevents information from earlier tasks from interfering with new analysis.